**Add key**, under **Encryption keys** on the Claude Console's Data retention page, registers a Google Cloud KMS key as a customer-managed encryption key (CMEK) on Claude Platform. Enter a **Display name** in the dialog box. If it asks for a provider, pick **Google Cloud KMS** and click **Continue**. Confirm that your key carries the **Organization label** displayed there, paste the key's full resource name into **Key resource name**, and finish with **Add**.